The prior-auth-review-skill in Anthropic's anthropics/healthcare repository requires a notification before and after each MCP call, and it gives reasons for doing so. The skill says these notifications provide an audit trail of all data sources consulted and demonstrate the thoroughness of the prior authorization review process. It also says they make AI decision-making transparent and explainable and help users understand what information drives recommendations.